**Q: What happens in Claude Code if the component that polices mods hits an error? Do users' mods just get let through?**

They get refused. The component is the built-in guard, a policy mod that Claude Code loads ahead of every mod a user installs, where a mod is a plugin that runs code inside Claude Code. The guard fails closed in two cases:

- If it can't read managed settings, the settings an organization's admin deploys, it refuses every user's mod at load.
- If it can't check the deny rules for a tool call that a user's mod approved, it refuses the call.

The guard itself has to load. An admin who sets `prependPlugins` in managed settings keeps it by listing `sec-default@builtin` there.